**Q: I don't use a screen reader, but I switch windows while Claude Code works and miss it when Claude is waiting on me. Do I have to enable screen reader mode to get a beep?**

No. Screen reader mode rings the terminal bell when Claude Code needs attention, but you can get a similar bell outside that mode. Set the Claude Code setting `preferredNotifChannel` to `"terminal_bell"`:

```json
{
  "preferredNotifChannel": "terminal_bell"
}
```

With that value, Claude Code rings a terminal bell when Claude is waiting on you, and you don't have to switch to the plain, linear text output that screen reader mode uses.